**Q: In the sample REVIEW.md from Anthropic's AI-native SDLC playbook, bad naming gets flagged as Important, doesn't it? We've always treated naming as a serious review issue.**

It doesn't. REVIEW.md is the policy file that tells Claude how to review pull requests, and the playbook's sample classes style and naming as nits, meaning minor findings. "Important" is reserved for findings that would break behavior, leak data or breach a policy. The sample also limits the noise: each review reports at most five nits and gives the remainder only as a count. Two categories are left out entirely, generated files and anything CI already enforces.

```markdown
## What Important means here
Reserve Important for findings that would break behavior, leak data
or breach a policy. Style and naming are nits.

## Cap the nits
Report at most five nits per review; summarize the rest as a count.

## Do not report
Generated files under src/gen/ and anything CI already enforces.
```